A skincare shop's marketing lead asks Claude, using the QuickDesign skill, which Facebook ads to stop and which deserve more money. The grades that come back seem out of date to her.

In the QuickDesign CLI, `quickdesign meta radar` grades ad creatives to show which ads to kill or scale. Adding `--compute` re-syncs the data first:

```bash
quickdesign meta radar --account act_X --human
quickdesign meta radar --account act_X --compute --human
```

The QuickDesign skill's guidance is to run `radar --compute` once when the radar numbers or the `quickdesign meta report` numbers look stale, and then re-read them. It also says not to run `--compute` repeatedly in a loop. Each run hits the Meta API hard and takes about 30–90 seconds, so in her case one re-sync followed by a fresh read is the right sequence.